A production scheduler is called to the floor near the end of setting up Claude for Manufacturing, just as the review of ways to link the plant's other systems begins. He wants to stop now and pick it up another day without losing track.

The connector options step of the plugin's `onboarding` skill is deferrable. Saying "Later" ends the step. Each system it would have covered stays on the gaps list, the skill's record of what is still missing, marked "connector options not reviewed". When the scheduler has time, he can ask "what are our connector options", and the step runs again on its own, without the rest of onboarding.